After refining a pipeline review in Claude Cowork, a seller may want those standards applied on every later run. Telling Cowork "Make what we've done in this task so far into a skill, or edit the /pipeline-review skill with my feedback." covers both available options: preserving the finished work as a new skill, or adjusting the existing one. This is possible because plugin skills like the Sales plugin's `/pipeline-review` can be customized through conversation.